Support for client-side fallback has three limits. The feature, which is Claude SDK middleware that resends a refused request to the next model on a list you supply, is in beta on every platform that offers it. It covers select Claude models rather than all of them, and the model list varies by platform. It also works only on the Messages API, where the middleware handles calls to the SDK's beta Messages methods. Claude Managed Agents doesn't offer it, so a refused turn there has to be handled another way.